Double-encoding is what the Zoom plugin's Recording & Transcription guide prescribes for a Zoom meeting UUID that contains `/` or `//` before it goes into the recordings API path. The example applies `encodeURIComponent` twice:

```javascript
// Double-encode UUID if it contains '/' or '//'
const encodedUuid = encodeURIComponent(encodeURIComponent(meetingUuid));
```

The resulting `encodedUuid` is then placed in the URL `https://api.zoom.us/v2/meetings/${encodedUuid}/recordings`, which the guide calls to look up a meeting's recording files.